**Where `browser_toolset_20260801` can be declared**

`browser_toolset_20260801` goes in the `tools` array of a Messages API request, which is the API that offers Claude's browser use tool. Only select models support it, for example Claude Opus 5.5, Claude Sonnet 5 and Claude Haiku 5.5, and a request naming an unsupported `model` gets an `invalid_request_error`. Claude Managed Agents does not offer the tool.